**Questions from a personal Claude user joining a Team or Enterprise plan**

*I already use Claude personally with my work email. Can my company still invite me?*

Yes. An existing personal account on your work address doesn't block the invitation. After you join, you have two accounts: the personal one and the Team or Enterprise plan account.

*How do I move between them?*

Click your initials or name in the lower left corner of Claude and toggle accounts from that menu.

*Do I have to give up the personal account?*

You can keep both accounts, unless your organization has claimed your account. Closing the personal one is also an option. Be aware that not everything moves from a personal account to the organization.

*My organization used "Sign out everywhere" on me, and my individual plan was signed out too. Is that expected?*

It is. "Sign out everywhere" is a beta feature for ending a member's sessions after a lost device or a possible account compromise. Sessions and trusted devices belong to your account, so the sign-out extends to any other organization or individual plan you use. You can sign in again right after.

*Where can I see whether my seat is Standard or Premium?*

That depends on your role. Admins, Owners, and Primary Owners see seat types in the Tier column under Organization settings > Members. Without one of those roles, Claude doesn't show you your own seat type, so ask an Owner or Admin in your organization to confirm it.